**Java: we pass the key as a system property**

*Our service never calls `apiKey` in code. Ops supplies it through the `anthropic.apiKey` system property. Does that dodge the header change? We also have an `AwsBackend` client.*

The system property is included. In the Anthropic Java SDK for Claude API version `2026-10-21`, the key is sent as `Authorization: Bearer <key>`, the header `authToken` already uses, when it comes from any of these:

- `apiKey` on the `AnthropicOkHttpClient`, `AnthropicOkHttpClientAsync`, or `AnthropicBackend` builder
- the `ANTHROPIC_API_KEY` environment variable
- the `anthropic.apiKey` system property

Your AWS client sees no difference, because `apiKey` on the `AwsBackend`, `BedrockBackend`, and `BedrockMantleBackend` builders was already a bearer token. The `FoundryBackend` builder is the exception in the other direction: its `apiKey` still goes out as `x-api-key`.